`sandbox_egress_restricted` is an error code that the Claude API can return when a caller regenerates an organization webhook endpoint's signing secret with the beta call `POST /v1/organizations/webhooks/{webhook_endpoint_id}/regenerate_signing_secret`. It comes with HTTP status 403, and the code appears as the value of `error.details.error_code` in the response body. The same endpoint can also return the Claude API's general HTTP errors.